Computer use and browser use are separate tools, and each sits behind one of the beta toolset classes in the Python and TypeScript SDKs. The computer use tool, through which Claude receives desktop screenshots and uses the mouse and keyboard, comprises 17 tools and has coordinates and image limits. The browser use tool, through which Claude navigates, reads and interacts with webpages, has member tools and a `browser_state` block. Each tool has security considerations of its own.